A handover tool at an advertising agency summarizes what a departed account manager had been working on. It looks the person up in the current Claude member list, finds no match, and reports that no history exists.

The missing row is expected. List organization users, in the Compliance API, includes a person only while they are an active member of the organization, and a removed user drops off the list immediately.

The history is still there. That person's past activity remains queryable through the Compliance API's Activity Feed for the full retention window, indexed by the same `user_...` ID. The tool should pass that ID in the Activity Feed's `actor_ids[]` filter. Since the member list stops returning the record upon removal, saving each `id` alongside `email` on regular runs gives the tool an ID to query later.